Whoever opens a link made by the Claude API's Create Action URL endpoint takes a particular action, and the caller chooses that action when requesting the link. The choice goes in the request body, while the path identifies the user profile. The body parameter that holds it is called `action` and has the type `UserProfileAction`. A request that asks for enrollment, for example, sets it like this:

```json
{"action": {"type": "enroll_end_user"}}
```